An associate product manager has just received a first draft of a requirements document from Claude. One part feels thin, and he still owes the developers a task list and his director a short case for funding. He wonders whether the session ends with the draft.

The write-spec skill in Anthropic's product-management plugin continues past that point. Its final workflow step, Review and Iterate, tells Claude to do three things after generating the PRD (product requirements document): ask whether any sections need adjustment, offer to expand on specific sections, and offer to create follow-up artifacts. The artifacts it names are a design brief, an engineering ticket breakdown and a stakeholder pitch.

He can have the thin part expanded, then accept the ticket breakdown for the developers and the pitch for his director.